**Q: Where do the playbooks in Anthropic's On-Call Kit come from, and how do I know which parts to trust?**

Setup drafts them from your team's own past incidents. It reads alert threads, pager history and postmortems, and writes playbooks based on what your team actually did. Your team then reviews and corrects the drafts, so nobody writes them from scratch.

To help with that review, every mined playbook claim carries a provenance tag, an annotation saying how many incidents support it. A typical tag looks like this:

```
(seen 2×, unverified)
```

The count shows how much incident history stands behind each claim as you read through a draft.